Each of the three AWS credential variables maps to one named argument when PHP code authenticates to Claude on Amazon Bedrock (`bedrock-runtime`): `AWS_ACCESS_KEY_ID` feeds `accessKeyId`, `AWS_SECRET_ACCESS_KEY` feeds `secretAccessKey`, and `AWS_SESSION_TOKEN` feeds `securityToken`. Add a `region`, and the Anthropic PHP SDK method that receives all four is `Bedrock\Client::withCredentials`. Claude Opus 4.6 can return a 400 error if the SDK sends API version `2026-10-21`, so stay on the last major version before it.

```php
<?php

use Anthropic\Bedrock;

$client = Bedrock\Client::withCredentials(
    accessKeyId: getenv('AWS_ACCESS_KEY_ID'),
    secretAccessKey: getenv('AWS_SECRET_ACCESS_KEY'),
    securityToken: getenv('AWS_SESSION_TOKEN'),
    region: 'us-west-2',
);

$message = $client->messages->create(
    maxTokens: 256,
    messages: [['role' => 'user', 'content' => 'Write a slogan for a bakery.']],
    model: 'global.anthropic.claude-opus-4-6-v1',
);
```